Alerts at an online auction house fire on exception class names found in logs. The rules were written for the Python and TypeScript services that call Claude, then converted for a new C# service by adding `Anthropic` in front and swapping `Error` for `Exception`. When an API key was revoked, the C# service raised no alert.

The conversion fails where the Claude C# SDK picks different words. The names for 401, 403 and 422 are:

| Status | Python and TypeScript | C# |
| --- | --- | --- |
| 401 | `AuthenticationError` | `AnthropicUnauthorizedException` |
| 403 | `PermissionDeniedError` | `AnthropicForbiddenException` |
| 422 | `UnprocessableEntityError` | `AnthropicUnprocessableEntityException` |

A revoked key produces a 401, so the C# rule must look for `AnthropicUnauthorizedException`. A key that lacks permission for a resource produces a 403 and needs `AnthropicForbiddenException`. The C# classes are in the `Anthropic.Exceptions` namespace.